Win rates, renewals, bookings, slippage, activity, demos, deals and exports all fall within the stated uses of one skill, as does Salesforce MCP or CLI setup. The skill's overall job is guiding Salesforce pipeline reviews. It is named salesforce-ask, and it comes with the Sales Analytics Agent plugin listed on the Claude marketplace.